**Reviewing a teammate's federation rule for GitHub Actions. What do the three keys under `match` each check?**

Each key corresponds to part of the identity token that GitHub signs for the run. Here is a `match` object for Claude API Workload Identity Federation:

```json
{
  "subject_prefix": "repo:your-org/your-repo:ref:refs/heads/main",
  "audience": "https://api.anthropic.com",
  "claims": {
    "repository_owner": "your-org"
  }
}
```

`subject_prefix` applies to the `sub` claim, and this value is the form GitHub uses for a push to main in `your-org/your-repo`. `audience` applies to `aud`, the audience the workflow chose when requesting the token. `claims` covers other token fields, here `repository_owner`.

In your review, confirm that the combination matches only the workflow runs your team intends to trust.